`depl_` is the ID prefix of a scheduled deployment in Claude Managed Agents, currently a beta product. Such a deployment runs an agent on a recurring cron schedule, and every time the schedule fires, a session is created. Deployments live under `/v1/deployments` in the API and under `client.beta.deployments` in the Python and TypeScript SDKs, which add the `managed-agents-2026-04-01` beta header automatically.